**`history-import-status.json`: when a computer has finished migrating**

`history-import-status.json` is the per-user status file that Claude Desktop 4.16336.0 and later writes while moving a user from a cloud provider to Claude Enterprise. An entry in it has finished once its `state` is `complete` or `nothing_to_copy`. A computer has finished when it holds at least one entry for the organization and all such entries have finished. Admins still keep the `importThirdPartyHistoryIntoOrgUUID` configuration key deployed afterward. They also keep the data from Claude (third-party), the app that ran on the cloud provider, even with an empty `gaps` list. **Settings > Privacy > Import** depends on both.